**Q: How much data comes in each Zoom Video SDK raw audio callback on Windows? Can I treat it as a fixed size?**

The size isn't fixed. The Zoom plugin's Raw Audio Capture example, in Anthropic's knowledge-work-plugins repository, says the buffer size per callback varies and is typically 640-1280 bytes, which it gives as 20-40 ms of audio. That range is only typical, and the example's own code doesn't hard-code a length. It asks each `AudioRawData` object, the argument that carries the audio into the callback, for its size in bytes with `GetBufferLen()` and writes that many bytes:

```cpp
char* buffer = data->GetBuffer();
unsigned int length = data->GetBufferLen();

if (m_outputFile.is_open() && buffer && length > 0) {
    m_outputFile.write(buffer, length);
}
```